`"claude-opus-5-6"` is the model value in the Python and TypeScript programs of the Claude API quickstart. The C# program selects the same model with `Model.ClaudeOpus5_6`, and the Go program does so with `anthropic.ModelClaudeOpus5_6`. Whatever the spelling, each of the four Anthropic SDK examples pairs the model with a max-tokens value of 1000.

```python
model="claude-opus-5-6",
max_tokens=1000,
```

```typescript
model: "claude-opus-5-6",
max_tokens: 1000,
```

```csharp
Model = Model.ClaudeOpus5_6,
MaxTokens = 1000,
```

```go
Model:     anthropic.ModelClaudeOpus5_6,
MaxTokens: 1000,
```